**`medium` or `high`: which default effort applies?**

The answer depends on the model named in the Claude API request. `high` is the default for Claude Opus 5, while `medium` is the default for Claude Opus 5.5, Claude Opus 5.6 and Claude Sonnet 5.6. Since thinking on those last three is always on, a developer who wants more or less of it cannot set a token budget or disable it. The control to change is `output_config.effort`, shown here as a TypeScript SDK request field:

```typescript
output_config: { effort: "low" },
```